Re-running failures at higher effort, the Claude Platform policy of trying each task at a low effort setting and retrying only failed ones at a higher setting, comes with two conditions. First, it needs a failure signal, such as the tests that SWE-bench Pro supplied in Anthropic's measurement; a checker that approves bad work lets those failures through. Second, each task that fails the first pass consumes the wall-clock time of two runs, so the saving is paid for with latency on those tasks.